At a university computing lab, Ingrid supports researchers whose home directories sit on a shared network drive. Some reported that Claude Code forgot their login, and others that a session opened without their connected tool servers or the folders they had already trusted.

Claude Code 2.1.318 improved both cases. On shared network home directories, `~/.claude.json`, settings files and the stored login survive saves better: they are less often deleted, briefly emptied or replaced by a near-empty or older copy. Sessions on network file systems also look again when the configuration file is wrongly reported as missing, so fewer start without the user's MCP servers and trusted folders. The changelog says "less often" and "fewer", so Ingrid tells the researchers that updating to 2.1.318 makes these problems rarer without promising that they are gone.